On rollout morning, Priyanka's help desk fills with developers who hit a sign-in limit in Claude Code on their first attempt. When she opens the audit events, every entry shows the same IP address, and it belongs to the load balancer.

The Claude apps gateway behind that load balancer hasn't been told to trust it. If a load balancer appends each client's address to the `X-Forwarded-For` header, its source ranges have to be listed in `listen.trusted_proxies` in the gateway's config file, `gateway.yaml`.

Until the ranges are listed, all developers share a single per-IP sign-in limit. The gateway also uses the load balancer's IP when it evaluates the `access_control` lists and when it writes audit events. Priyanka's fix is to look up the load balancer's source ranges and add them to `listen.trusted_proxies`.